**A `tool_use` block shows up in a Claude Opus 5.6 response. Can I execute it right away? All my tools are strict.**

Look at the stop reason before you act on it. The stop reason is the value that tells you why the response ended, and with strict tool use or structured outputs on Claude Opus 5.6 it decides whether the content is usable. Run tool calls only when the stop reason is `tool_use`. For a structured JSON output, the matching rule is to use it only when the stop reason is `end_turn`.

Strict tools don't make this check unnecessary. Claude Opus 5.6 can, in rare cases, end a response with `schema_enforcement_failed` when it doesn't match your schema (Amazon Bedrock returns an error instead), and that response should be discarded.